**Blank output or a missing route in the connection check**

Suppose the connection check on a Claude Enterprise MCP tunnel, which searches the tunnel client's log, doesn't give the expected output. Nothing printed in the first seconds means you repeat the search. Should the repeat also find no `relay authenticated` line (the sign of an accepted connect token), move to the case called "The tunnel client never connects". If the lines are there and a route name you expected is absent from them, the remedy is adding the route. Research preview tunnels are covered only from release 3.0.0.